The lbo-model skill in Anthropic's anthropics/financial-services repository assigns four font colors to cells in an LBO (Leveraged Buyout) model. Blue (0000FF) marks hardcoded inputs, meaning typed numbers that don't reference other cells. Black (000000) marks formulas that use operators or functions, such as `=B4*B5` or `=SUM()`. Purple (800080) is for direct links to cells on the same tab with no calculation, such as `=B9`. Green (008000) is for links to cells on different tabs, such as `=Assumptions!B5`.